**Design note: where the model runs in a Claude moderation pipeline, and where it doesn't**

The content moderation pipeline in the Claude Cookbook ("Content policy enforcement with Claude", August 13, 2026, Python) has three stages, and each one runs at a different frequency.

*Compilation* turns the written policy into JSON rules. It happens once per policy change, and it uses Opus.

*Extraction*, `pipeline.extract_fields`, turns a piece of content into typed fields. There is one Claude call for every item, so this is the stage that scales with volume, and it uses Sonnet.

*Evaluation* applies the rules to the fields inside a rule engine that doesn't call a model.

The boundary between the last two stages is written into the extractor's system prompt:

```python
system="You extract facts. You decide nothing about policy; report only what you observe."
```

Claude therefore reports what an ad contains, such as its category or the wording of its disclaimer. Whether that content is acceptable is left to the rule engine.

One consequence concerns placement context, the dict that says where an ad will run (`country`, `state`, `channel`, `advertiser_tier`). Context is an input to evaluation, so changing it doesn't re-invoke the model. Fields that were already extracted can be evaluated again for another placement with zero model calls.

The guide's synthetic example shows the effect. A gambling ad was extracted once. Evaluated for New Jersey, it was blocked by rule `5.1_nj_gambling_helpline`, since its disclaimer "Gamble Responsibly." didn't match `1-800-GAMBLER`. Evaluated for California, the identical fields were approved, because that rule is out of scope there. The policy and brand are made up and don't represent real advertising requirements.